Dana manages a bicycle repair shop and is good at going back and forth with AI until an answer reads well. Her trouble sits at the edges: she hands over tasks without thinking first, and she uses the results without a final check. Claude Academy's AI Fluency for Small Businesses course gives her a map of four skills: Delegation, Description, Discernment and Diligence. Description and Discernment make up the loop she already runs, in which she describes a need, judges the response and describes again. The other two surround it as the outer loop. Delegation sets the stage before she writes a prompt, by deciding what is worth handing to AI. Diligence closes the work, when she verifies, attributes and owns the final product.